A poetry-contest platform screens entries with Claude from a TypeScript backend. Its hand-written retry logic is being replaced, and the old design notes include a branch titled "backup call rejected because the credit didn't work". The developer asks whether the new setup needs that branch.

The client-side refusal fallback middleware (beta), `betaRefusalFallbackMiddleware()` in TypeScript, covers this case already. A refusal can carry a credit token when the `fallback-credit-2026-07-01` beta is sent, which is the middleware's default. On the retry, the middleware passes that token with `mode: "best_effort"`. In that mode, a token that fails doesn't fail the retry, so the fallback model can still answer.

Other retry failures remain possible. For example, a `speed` or effort level that the fallback model doesn't support returns that model's 400 error.